**Q: I'm new to Claude Code and would love a command where I give it a file and it writes the docs. Do I have to paste the file's contents in every time?**

No. A slash command can include a file's contents with the `@` syntax, and `@$1` points it at the path given as the first argument. The "Documentation Pattern" in the plugin-dev plugin's command-development skill works this way:

```markdown
---
description: Generate documentation for file
argument-hint: [source-file]
---

Generate comprehensive documentation for @$1 including:

- Function/class descriptions
- Parameter documentation
- Return value descriptions
- Usage examples
- Edge cases and errors
```

The `argument-hint: [source-file]` line documents that a file path is expected. Claude is asked for five things: function/class descriptions, parameters, return values, usage examples, and edge cases and errors.